The address claude.ai leads to one specific way of using Anthropic's Claude, and that interface is called Chat. When a colleague asks where to find Claude's Chat interface, the answer is claude.ai. It is a distinct entry among Claude's interfaces, listed apart from Claude Desktop, the Claude Console / API, and the mobile apps for iOS and Android.